On busy weekends, a campground network's availability query fails under heavy load. The developer's handler throws an exception and abandons the conversation, leaving the script Claude wrote paused with no answer.

Programmatic tool calling, where Claude's code calls your tools from a code execution container (`code_execution_20260120` or later), gives failures a simple path. Send the error as the `content` string of a `tool_result`, with `tool_use_id` matching the pending `tool_use` block:

```json
{
  "type": "tool_result",
  "tool_use_id": "toolu_abc123",
  "content": "Error: Query timeout - table lock exceeded 30 seconds"
}
```

Claude's running code receives this error and can handle it. The block travels in a `user` message that contains only `tool_result` blocks, and the continuation request passes the paused response's `container` ID and the same `tools` array.